**Is there a Claude plugin for people who run LinkedIn ads? What would it actually cover?**

Yes. LinkedIn Ads Skills by PaidSync.ai is a plugin listed in the Claude marketplace, and it provides skills for LinkedIn Campaign Manager. Its listing names six areas of work. The first is an account audit. The second is finding wasted spend, broken down by job title, seniority and company. The third is a check of the Insight Tag and conversion tracking. The plugin also reviews and builds Lead Gen Forms, builds campaigns, and writes a results recap. Each of those areas corresponds to one skill in the plugin.